**Respond in all channels**

**Respond in all channels** is the switch at the top of the **General** tab on Claude Tag's **Slack** page, which holds organization-wide settings. Turning it off stops Claude from responding in every Slack channel, except in workspaces and channels whose own switch is on. Some organizations see **Respond in channels** there instead. Turning that version off stops Claude in every channel of every connected workspace.